Anthropic Interviewer is a research survey tool on consumer products such as Claude Free, Pro, and Max, and its results may reach the public in two forms. For sessions completed on or after September 29, 2026, Anthropic may publish and share research summaries that are aggregated or de-identified. It may also publish and share an individual participant's de-identified responses, consistent with the choices that person makes during the session, where applicable.